**Large output limit, but I want one message back**

*Our Rust code expects a single finished message from the Claude API. We need room for 64,000 output tokens. Does that mean redesigning everything around chunks?*

No redesign is needed, only a different call. A limit that large goes through `create_stream(params)` rather than `create()`, because with the default timeout the Rust SDK's `create()` fails before sending when `max_tokens` is above 21,333. Combine `accumulate()` with `final_message()` and you still end up holding the complete message:

```rust
let params = params.max_tokens(64000);
let mut stream = client.messages().create_stream(params).accumulate().await?;
let message = stream.final_message().await?;
```

`accumulate()` belongs before `.await` and makes the stream build the final message. The event loop can be left out, so your code never has to touch individual chunks.